The `events` value yielded by `runner.AllStreaming(ctx)` is itself something to iterate over. In the Claude API Go SDK's streaming tool runner, which is in beta and comes from `client.Beta.Messages.NewToolRunnerStreaming`, the outer `range` produces `events, err` pairs, and ranging over `events` produces `event, err` pairs. Since both levels deliver an error value, each loop opens with its own check.

```go
for events, err := range runner.AllStreaming(ctx) {
    if err != nil { log.Fatal(err) }
    for event, err := range events {
        if err != nil { log.Fatal(err) }
        fmt.Print(event.Delta.Text)
    }
}
```